Kenji, a lab technician, has a nightly job that sorts instrument exports in a local folder. Since his institute moved Claude Desktop from a cloud provider to Claude Enterprise, the job runs in the cloud, and he assumed he could quit the app and go home.

He needs to leave it open. A scheduled task that Claude Desktop moved to the Claude Enterprise cloud still reaches its folders through Claude Desktop on the user's computer, and the app must be open for that. Through this link, each run can read and change files in the task's folders and run commands on them in the sandbox on Kenji's computer. Although the move to the cloud didn't upload the files, the contents of any file that a run reads go to Anthropic.